**Q: TypeScript Foundry SDK, streaming tool calls. When did the handling of half-finished JSON change?**

Version 0.4.0, released on 2026-06-18. In that release of the Anthropic Foundry SDK for TypeScript, the streaming code was changed to lazily parse partial tool JSON input. "Partial tool JSON input" means the incomplete JSON of a tool's input that exists while a response is still streaming, and "lazily" means that the parsing is deferred instead of done eagerly. It was the only feature listed for 0.4.0, and the release did not flag it as a breaking change. If you are comparing streaming behavior across versions, 0.3.0 (2026-06-05) is the last release before lazy parsing and 0.4.0 is the first with it.